**Session is idle but my Managed Agents output file isn't listed. Lost?**

I call the Files API the instant the session goes idle, and occasionally the deliverable is absent. I also worry about downloading a half-uploaded file.

**Answer:** A brief lag is expected. In Claude Managed Agents (beta), output files show up in the Files API list shortly after the agent finishes writing them, which can be a few seconds after the session becomes idle. When an expected file is missing, wait briefly and repeat the list request, which in Python looks like this:

```python
files = client.beta.files.list(scope_id=session.id, betas=["managed-agents-2026-04-01"])
```

Partial uploads aren't a concern for listed files: a file's presence in the list means its upload has completed.